Cheese makers using a small creamery's production app want two additions. One is an ordinary spreadsheet of milk yields. The other is an aging schedule that follows the creamery's own rules about turning and washing each style of wheel.

Agent Skills in the Claude API address both, through two kinds of Skill. Pre-built Skills come from Anthropic and extend Claude with specialized expertise for tasks such as creating documents, analyzing data and processing files. The Excel Skill, `xlsx`, creates and analyzes spreadsheets, so it handles the yields. The other pre-built Skills are `pptx`, `docx` and `pdf`.

None of the four is about aging cheese. That knowledge belongs in a custom Skill, one that the developer builds to carry domain-specific expertise. The Agent Skills Cookbook has examples of building custom Skills, at https://platform.claude.com/cookbook/skills-notebooks-01-skills-introduction.